**SharedArrayBuffer in Zoom Video SDK web apps**

SharedArrayBuffer is a browser JavaScript feature whose absence is one of the causes of HD video failing in the Zoom Video SDK for web, according to the Zoom plugin's troubleshooting guide in the anthropics/knowledge-work-plugins repository. An app tests for it by checking whether its type is `'function'`. Enabling it takes two server response headers, known together as COOP/COEP.

```javascript
const sabAvailable = typeof SharedArrayBuffer === 'function';
if (!sabAvailable) {
  console.warn('SharedArrayBuffer not available - add COOP/COEP headers');
}
```

```
Cross-Origin-Opener-Policy: same-origin
Cross-Origin-Embedder-Policy: require-corp
```